**Predictive Site Ranking: who it is for and when it is used**

Predictive Site Ranking is a tool in Medidata's MCP Connector for Claude. The connector's Claude marketplace listing says it enables Intelligent Trials customers to predict which clinical trial sites align with enrollment goals. The stage it is meant for is protocol planning. It is one of two tools that the connector offers Medidata users; the other, Platform Help, queries Medidata's platform documentation.